**Worked example: debugging fast mode with client-side fallback**

A developer builds a TypeScript tool on the Claude API and adds client-side fallback, the beta SDK middleware that retries refused requests on a developer-supplied list of models. The tool hits two errors in turn.

**First error: nothing is sent.** The SDK says that `fallbacks` isn't supported with the middleware. The developer had left the `fallbacks` parameter in the request. Since that parameter and the middleware perform the same job, the SDK stops before the request goes out. The developer removes the parameter. Sending the request from a client without the middleware would also have cleared the error.

**Second error: a 400 on the retry.** A request is refused, the middleware retries, and the retry fails. The original request contained this setting:

```
speed: "fast"
```

Retries reuse the original settings, and a fallback model might not accept them. Fast mode commonly causes this failure. For any such 400, the remedy is applied on the fallback entry, the list item for that model: the field named in the error gets another value, or `null` to drop it. Here the error names `speed`, so the developer sets `speed` to `null` on the entry.

**Confirming the result.** The developer repeats the request without streaming. The response's `model` field and `fallback` blocks show which models ran. To find out whether the fallback credit applied, the developer reads `usage.fallback_credit`, a check made on a non-streaming response like this one.